A city library consortium reaches Claude through Microsoft's cloud, while a partner university uses Google's. They plan to share one script that resends declined items from bulk book-blurb jobs, and each side asks whether the approach is supported where it runs.

The approach is retrying refused batch requests: finding results in a Claude Message Batch that are `succeeded` with the stop reason `refusal`, then sending those requests to another model. Anthropic lists it as stable on seven platforms:

- Claude API
- Amazon Bedrock
- Amazon Bedrock (bedrock-runtime)
- Claude Platform on AWS
- Claude Models on Google Cloud (Anthropic managed)
- Claude Models on Google Cloud (Google managed)
- Microsoft Foundry

The consortium is covered by Microsoft Foundry, and the university is covered under either form of Claude Models on Google Cloud. Both still have to collect and resend refusals themselves, because batches lack server-side fallback.